**Q: Two things I need from Zoom's calendar API: see every occurrence of a repeating meeting entry, and shift an entry over to a different calendar. Are there calls for those?**

There is a dedicated operation for each in the Zoom Calendar API. `Instanceevent` lists all instances of a specified recurring event. `Moveevent` moves a specified event from one calendar to another specified calendar. The first is a GET and the second is a POST, and both extend the path of the individual event:

```
GET  /calendars/{calId}/events/{eventId}/instances   Instanceevent
POST /calendars/{calId}/events/{eventId}/move        Moveevent
```

Both operations appear under the events tag in the Calendar reference of the partner-built Zoom plugin, in the GitHub repository anthropics/knowledge-work-plugins.